**Removing a store together with its history**

Version history in Claude Managed Agents belongs to the memory store (beta), so deleting individual memories does not clear it, and archiving does no more than make the store read-only and unattachable to new sessions. To get rid of the store, all its memories and all their versions at once, and for good, send `DELETE /v1/memory_stores/{memory_store_id}`. Python code calls `client.beta.memory_stores.delete()`, and the command-line form is `ant beta:memory-stores delete`.